# How to Build a Vulnerability-Scanning Sandbox, Following Anthropic's Guide

Anthropic's May 27, 2026 guide "Using LLMs to secure source code," written for work with Claude Opus, recommends a sandbox: an isolated environment in which agents run safely and test their findings. These steps follow its advice.

1. **Match isolation to the threat model.** Containers are fine for a discovery agent that reads code. The target and its proofs of concept (PoCs, artifacts that demonstrate a bug) belong in a microVM like Firecracker or a full VM, with egress (outbound traffic) locked down so nothing reaches production systems.
2. **Keep credentials out.** The agent should never have `~/.aws`, `~/.ssh` or `.env` available.
3. **Mirror production closely enough.** Leaving out a dependency such as a queue or datastore can under-report bugs. Leaving out a defense such as a web application firewall (WAF) or auth gateway produces unexploitable findings that production already mitigates.
4. **Pin as much as possible.** That covers image tags, commit SHAs, dependencies and build commands. Cache a local copy so the build needs no network, and aim for a durable container that multiple testing loops can load.
5. **Use the network only for setup.** Pull dependencies, build, install tools, deploy the target and run the existing tests.
6. **Snapshot, then remove network access.** While scanning, permit traffic only to the model API through a local proxy, and load the snapshot at the start of every run.

A reference implementation is described in the `README.md` of the demo harness that accompanies the guide. There, agents and targets run in gVisor-isolated containers with egress locked to the model API, the target is built from a Dockerfile pinned to a specific commit, and `setup_sandbox.sh` handles setup.